**Q: A customer got a message from us ending in "[Practice Name]". I assumed Claude would always hand back finished copy. What happened?**

The likely cause is that your prompt never supplied that name. In a Claude Academy example for Claude Platform, a dental reminder prompt gave no practice name or phone number, and Claude left blanks where it had no facts. The recorded reply said "please call us at [phone number]" and was signed "[Practice Name]". If your app sends the reply unchecked, nobody fills in those blanks, and they reach the user exactly as written. Add the facts the reply needs to the prompt, and state that no one reviews the message before it goes out. When testing, read each reply as raw text and look for leftover brackets.